# Troubleshooting Claude Desktop gateway single sign-on with Entra ID

These checks apply when Claude Desktop signs users in to an LLM gateway through Microsoft Entra ID in the browser.

**The browser sign-in doesn't complete.**
Compare the redirect URI on the Entra application with this exact string:

```text
http://127.0.0.1/callback
```

A URI that uses `localhost` or drops `/callback` is wrong. Also confirm that it is listed under **Custom redirect URIs** of the **Mobile and desktop applications** platform in the **Authentication** blade. Claude Desktop chooses a free port each time it signs in, and no other Entra platform allows any local port.

**The user signed in, but LiteLLM rejects them.**
LiteLLM rejects a user who has no LiteLLM user record. Create the record with the user's `oid` value as its user ID (Okta uses `sub` instead), or set up creation of records at first sign-in. Separately, when `enforce_rbac` is `true`, LiteLLM refuses a token that doesn't identify a user.

**The connection settings may be wrong.**
Open **Developer > Configure Third-Party Inference…** and look at the **Connection** section. **Inference provider** should be **Gateway** and **Credential kind** should be **Interactive sign-in**. Check the end of **Gateway base URL**: Claude Desktop appends `/v1/messages` itself, so the value should look like `https://llm-gateway.example.corp`, with no trailing `/v1`.

**A user sees "Sign in again".**
This prompt is expected when the session was revoked or has expired under your tenant's policy, and it reopens the sign-in page in the browser. Otherwise, Claude Desktop keeps users signed in after they use the **Sign in with your organization** button, and it refreshes their token in the background.